**Troubleshooting: Cut-Off and Varying Responses from the Anthropic API**

**Symptom: the answer stops before it seems finished.**

Start with the structured response that the Anthropic API returns when generation completes. It contains the message (the generated text), usage (the number of input and output tokens), and the stop reason (why generation ended). The stop reason is the part to read first.

A Claude model such as `claude-haiku-4-5` checks three conditions after every token it generates:

- *Max tokens reached.* The output has hit the limit specified in the request. Compare the output token count in usage with your limit, and set a limit that suits your use case.
- *Natural ending.* Claude generated an end-of-sequence token, which marks the end of its output.
- *Stop sequence.* Claude encountered a predefined stop phrase. Check whether that phrase could turn up in the middle of a normal answer.

Since these causes differ, your application logic should handle the different stop reasons separately instead of treating every response as complete.

**Symptom: the same question gets differently worded answers.**

Variation comes from how generation works. A model such as `claude-haiku-4-5` does not always pick the next word with the highest probability. It combines probability with controlled randomness, which produces natural, varied responses.

**Symptom: the cause is still unclear.**

Work out where in the request lifecycle the problem could arise: between the client and your server, between your server and the API, during model processing, or on the way back. Knowing the pipeline is what narrows a vague failure down to one place to inspect.